An image content block is how the Claude API TypeScript SDK sends a picture to Claude for vision. The user message's `content` becomes an array: one element has `type: "image"` and a `source` object that supplies the picture, and another is a text block carrying the question. This message goes to the regular `client.messages.create` call.

```typescript
import Anthropic from "@anthropic-ai/sdk";

const client = new Anthropic();

const response = await client.messages.create({
  model: "claude-opus-5-6",
  max_tokens: 16000,
  messages: [
    {
      role: "user",
      content: [
        {
          type: "image",
          source: { type: "url", url: "https://example.com/image.png" },
        },
        { type: "text", text: "Describe this image" },
      ],
    },
  ],
});
```